Wedding planners using a seating-chart app wait a long time for each layout. The developer, whose app calls Claude Opus 4.6, sees high thinking-token counts and suspects the model keeps reopening the choice between grouping guests by family and mixing them.

Claude Opus 4.6 can in some cases think extensively, which inflates thinking tokens and slows responses. There are two remedies. Lowering the `effort` setting reduces overall thinking and token usage. Explicit instructions can also constrain the reasoning:

```text
When you're deciding how to approach a problem, choose an approach and commit to it.
Avoid revisiting decisions unless you encounter new information that directly
contradicts your reasoning. If you're weighing two approaches, pick one and see it
through. You can always course-correct later if the chosen approach fails.
```

The prompt still lets Claude change course when new information contradicts its plan, such as a note that two cousins must sit apart.